Anthropic introduced its new blueprints for consumer agents and merchant agents against the backdrop, as the company describes it, of AI rapidly changing commerce and of consumer brands and platforms moving to respond. The person presenting those blueprints was Ali Shazal, who works in Applied AI at Anthropic. His walkthrough can be watched on demand as the webinar titled "Building Claude Commerce Agents."